**I'm about to merge a feature branch and don't want to wait on a full audit of our repo. Is Claude Security all-or-nothing? And will it edit my code once it finds something?**

No on both counts. The Claude Security plugin for Claude Code can scan a whole repository, but it can also limit itself to a set of changes: a branch's diff, a pull request's diff, or a single commit. For your merge, the branch diff is the scope to ask for:

```text
/claude-security scan my branch
```

As for edits, you choose which findings to turn into patches, and you review and apply those patches yourself. Change scans and patches both require Git.